**The Zoom Cobrowse SDK Key already sits in the CDN URL for anyone to read, so I figure the SDK Secret has to stay on the backend and the key is fine in the browser. Have I got the split right?**

Yes. The zoom-cobrowse-sdk skill in the partner-built Zoom plugin flags this as critical and notes that developers often embed the SDK Secret in frontend code by accident. The SDK Key is safe to expose. The SDK Secret must never be exposed and is used for server-side JWT signing, so the browser should fetch a token instead:

```javascript
// ❌ WRONG - Secret exposed in frontend
const jwt = signJWT(payload, 'YOUR_SDK_SECRET');  // Security risk!

// ✅ CORRECT - Secret stays on server
const response = await fetch('/api/token', {
  method: 'POST',
  body: JSON.stringify({ role: 1, userId, userName })
});
const { token } = await response.json();
```